Last week the team behind a sports-trivia generator switched on a new beta option for its Claude API requests. Since then, the code that picks up interrupted web searches by simply resending the conversation has started to hit 400 errors.

The option was Resumable Messages, which are in beta, and enabling them changes how a paused turn is continued. The Claude API might return the stop reason `pause_turn` when a long turn with server tools, such as web search, is paused. If the request enables Resumable Messages, that response is continued with its resumption token. A continuation request that enables Resumable Messages and has no token can return a 400 error.

The generator needs to keep the resumption token that belongs to each paused response and use it for the continuation. Requests that do not enable the beta continue by passing the paused response back as-is.